**What Claude Code must be told about a plugin catalog**

Before Claude Code can install from a catalog of plugins, it needs to know what the catalog is called, who owns it, and which plugins it offers. For each plugin it also needs an identifier and a place to fetch from. Those answers go in the required fields `name`, `owner` and `plugins`, with `name` and `source` on every object in the `plugins` array. Such an object is a plugin entry, and the file holding it all is `marketplace.json`, stored in the marketplace's `.claude-plugin/` folder.